Ten requests per minute is the validation allowance for a Claude Enterprise organization, and it is a single pool: checks of GitHub repositories and checks of `.zip` archives draw on it together. Every such request additionally uses up part of the 300-per-minute limit shared by Plugins API `GET` requests. These limits apply to Validate Plugin Marketplace Repository (`POST /v1/organizations/plugin_marketplaces/validate_repository`), whose 10-per-minute pool is also used by Validate Plugin Marketplace Archive.